Two shop owners both notice that leads cost more than before. Aisha, a florist, has been raising her budget and paying more per order each time. Ben, a locksmith, gets the same number of calls as ever while the price creeps up slowly.

The diagnostics reference of the ad-manager skill in Anthropic's Small Business plugin reads these patterns differently.

Aisha has rising spend with rising cost per result, which means the audience is running out. More budget buys worse results, not more of the same. The reference calls this "the most common misread in the whole discipline."

Ben has steady results with cost per result rising slowly. That is usually auction pressure, meaning competitors are bidding more, and not a broken campaign. It says the channel is getting more expensive, which the reference treats as a pricing conversation and not an optimization one.